**After the batch ends: collecting Claude's answers in Rust**

With the batch's status at `Ended`, the remaining step in Claude's Message Batches API is to fetch what happened to each request. The Anthropic Rust SDK delivers this one line at a time, each line carrying a `custom_id` that names the request and a `result` that describes its outcome. The method to call is `results` on the handle from `client.messages().batches()`, followed by a `try_next()` loop.

```rust
let mut results = batches.results(&batch.id).await?;
while let Some(line) = results.try_next().await? {
    let id = line.custom_id;
    // match on line.result here
}
```